**We photographed a box of old paper manuals and saved them as PDFs. PDFs are supported for citations, so these should work, shouldn't they?**

They won't if the files contain only page images. Claude can't cite images, so the Claude API citations feature can't cite a PDF that is a scan of a document and has no extractable text.

PDF citations depend on text: the API extracts the text from the file and chunks it into sentences, and those sentences are what gets cited. A pure scan gives that process nothing to extract. The PDF document type is intended for PDF files with text content, so check whether your manuals have extractable text before you build on citations for them.